**My understanding is that Metal's Claude tools can only look at workflows and can't start one. Correct?**

That is mistaken. The Metal listing in the Claude marketplace includes `run_workflow` alongside the tools for looking workflows up. There are five workflow tools in total:

- `list_workflows`
- `get_workflow`
- `list_workflow_runs`
- `get_workflow_run`
- `run_workflow`

The first two concern workflows themselves, the next two concern workflow runs, and the last one runs a workflow. One condition applies: Metal's description says that it runs approved workflows, and that it does so while respecting each user's Metal permissions. Workflows are also among the records that the listing says users can search, together with companies, deals, documents, people, activities and lists.